Nadia, a product designer at a recruiting-software company, is asked to reuse the generic "Allow access?" dialog for the step where a customer links its tenant to Claude for automatic staff sign-in. Any signed-in recruiter can approve that dialog.

The step is the consent screen of express admin setup for Enterprise Managed Auth, available on Claude Team and Enterprise plans. An administrator clicks **Connect** in Claude's auto-connect setup and approves this one screen, so it has four requirements:

* It names the workspace, meaning the customer's tenant in her product.
* It says what approval turns on.
* It states that approval replaces any current trusted issuers, since the setup endpoint stores the issuer Claude sends as the workspace's only trusted one.
* It lets only the workspace's administrators approve.